Left without instructions, Claude works out which language to answer in by reading the conversation. Production applications on Claude Platform should not depend on that inference and should name the target language explicitly. Take a tutoring product that must answer in Indonesian on turn one and still on turn thirty. The instruction needs a home that stays constant across all of those turns, and the system prompt is the most reliable one.